Uploaded files or S3 archives that need transcripts can be run through Zoom AI Services Scribe, in fast mode or as batch jobs. For this job the partner-built Zoom plugin for Claude relies on its `scribe` skill, and a developer may optionally add `zoom-rest-api` and `zoom-webhooks`. The plugin's `zoom-general` skill, found in the anthropics/knowledge-work-plugins repository, calls the scenario the Scribe Transcription Pipeline and links it to `use-cases/scribe-transcription-pipeline.md`.